**Long repair manuals and a "think harder" toggle**

Mechanics chat with a boat engine repair assistant that runs on Claude Sonnet 5.5 and keeps a long manual in the prompt cache. The app has a toggle for tougher diagnoses, and flipping it rewrites the request's top-level `effort` value, the main control over how much the model thinks. After each flip, the cached manual is lost.

That loss is expected, since changing top-level `effort` between requests invalidates the prompt cache. The toggle should make a per-message effort change instead, set through a per-message `output_config.effort`. This feature is in beta and keeps the cache. The new level applies to every later turn until another change replaces it.

Per-message changes need adaptive thinking. If the app sends `thinking: {"type": "between_tools"}`, the setting that runs without up-front thinking, a per-message change to a different level returns a 400 error.